After hiring three engineers, the creator of a bike-repair troubleshooting assistant moves from Claude Ultra to a Claude Team plan. He assumes the monthly Claude API credits will keep flowing into the same Claude Console organization without any action.

The connection doesn't carry over. Upgrading from Max or Ultra to Team ends the link to the Max or Ultra plan, and the team's credits have to be claimed separately. A Team owner can do that once the Team plan has been active for 7 days.

To claim, a Primary Owner or Owner who also holds the Admin or Billing role in the Console organization goes to **Organization settings > Billing** on claude.ai. In the **API credits** section, they select the organization and accept the program terms by linking.